Arfiti Estonia, the Estonia country pack for the Arfiti ERP in the Claude plugin marketplace, covers the Estonian monthly VAT return. According to its listing, the return comes in two forms: a KMD2 CSV, and XSD-validated XML with the KMD INF annex. The VAT coverage also includes a pre-close validation gate and the EC Sales List.